**We keep a memory store for each of our twelve microservices. Can one Managed Agents session mount all twelve for a cross-service refactor?**

Not all at once. A Claude Managed Agents session can have at most 8 memory stores attached, so twelve is over the limit. A memory store, in public beta, is a collection of small text documents that persists across sessions and is attached by listing it in the session's `resources[]` array.

Choose the stores before you start, because they attach only when the session is created and `sessions.resources.add()` does not accept the `memory_store` type. For your refactor, that means selecting up to 8 stores for one session, or dividing the work among sessions that each stay within the cap.